**`tasks/cancel` in Claude Code**

`tasks/cancel` is the request that Claude Code sends to ask a Model Context Protocol (MCP) server to cancel a task, the handle a server returns for a long-running tool call. One occasion for it is when Claude or the person stops the task while the server is connected. Exiting Claude Code is an exception: `tasks/cancel` isn't sent on exit.